Sheet-music rendering tools already live in an image that a choir-arrangement app maintains. What must be added before an agent session can run inside it?

For Claude Managed Agents (beta) with a spawn script, where the `ant` CLI poller calls your script to launch one sandbox per session, a short Dockerfile on top of your base image does it:

```dockerfile
FROM your-base-image
ARG ANT_VERSION=2.24.0
ARG TARGETARCH
RUN ARCH=$([ "$TARGETARCH" = "arm64" ] && echo arm64 || echo amd64) && \
    curl -fsSL "https://github.com/anthropics/anthropic-cli/releases/download/v${ANT_VERSION}/ant_${ANT_VERSION}_linux_${ARCH}.tar.gz" \
 | tar -xz -C /usr/local/bin ant
WORKDIR /workspace
VOLUME /workspace
ENTRYPOINT ["ant", "beta:worker", "run"]
```

The base image has to provide `/bin/bash`. The build uses `curl` only to download `ant`, which is unpacked into `/usr/local/bin`. A `TARGETARCH` of `arm64` selects the `arm64` release, and any other value selects `amd64`. The last three lines make `/workspace` the working directory and a volume, then set the worker as the entrypoint.